`claude.exe` is the agent helper through which Claude Desktop on Windows runs Chat conversations, Cowork tasks and Code sessions. It is a separate executable signed by Anthropic. The helper runs during those conversations, tasks and sessions, and it connects to the organization's Claude for Government host. With the standard installer, the app downloads the helper and places it under each user's profile rather than inside the package.